**Review comments on an offboarding script for self-hosted Claude Managed Agents**

The script under review is meant to stop a departing employee's scheduled deployments, which start agent sessions at set times. It's needed because those sessions keep starting in a person's name after they leave or lose their role. The script's outline:

```
subject:      the person's sub claim
list filter:  created_by_ids[] = subject
betas:        managed-agents-2026-04-01
then:         archive every result
```

**Betas (blocking).** The list request must carry `self-hosted-2026-12-01` as well as `managed-agents-2026-04-01`. As written, the server lists everyone's scheduled deployments. An administrator is allowed to archive anyone's, so the final step would archive other people's schedules too.

**Missing check (blocking).** Before archiving, confirm that each result names the departing person as its creator, and archive only those.

**Encoding.** Percent-encode the subject before placing it in the `created_by_ids[]` query parameter.

**Subject lookup.** The `sub` claim is correct only while `subject_claim` hasn't been set to another claim. Look up the subject in the identity provider using whichever claim the server is configured for.

**Coverage.** If the person also had the server API key, add a second listing with `server` as the subject, and send those results for review. Runs created with that key have an administrator's access and survive a key replacement.

Corrected outline:

```
subject:      percent-encoded subject (sub, or the claim set in subject_claim)
list filter:  created_by_ids[] = subject
betas:        managed-agents-2026-04-01, self-hosted-2026-12-01
then:         check the creator of each result, archive the person's
also:         list with subject server and review, if they had the key
```